`'refusal'` is the value of `$message->stopReason` that marks a refused Claude API request in the Anthropic PHP SDK. A response with that stop reason also includes `$message->stopDetails`, a structured object describing the refusal. Reading from it comes after a null check:

```php
if ($message->stopReason === 'refusal' && $message->stopDetails !== null) {
    error_log('Refused: ' . $message->stopDetails->explanation);
}
```

The first condition identifies the refusal, and the second confirms that the details are present before any property is accessed.